An escape room operator has a short Python client that starts a `reset_room` job as soon as the agent calls for it. Now a colleague asks which other tools the same client can safely serve.

The answer depends on permissions in Claude Managed Agents (beta, header `managed-agents-2026-04-01`). The client launches the custom tool, meaning a tool that its own code runs, directly from the call's event:

```python
case "agent.custom_tool_use" if event.name == "reset_room":
    threading.Thread(target=reset_room, args=(event.id, event.input)).start()
```

Nothing in those lines looks at the call's permission outcome. A program written this way must be used only with tools set to `always_allow`. A custom tool created through the API gets `always_allow` by default, so `reset_room` qualifies if it was created that way and kept the default. A tool on any other setting falls outside what this client can handle.